docket-watcher is a scheduled agent included in Litigation Legal, a plugin in the Claude marketplace. It watches court dockets for matters in the active portfolio. The listing says the agent pulls new filings, computes candidate deadlines, and cross-references against each matter's history and deliverables.